**Q: Minimum header for a claude-for-manufacturing variant manifest?**

Five header fields are required in the variant manifest, the document that `design-space-explore` hands to `trade-study-report` in Anthropic's claude-for-manufacturing plugin. `contract_version` is an integer. `site` is a string naming the plant the study belongs to, and even a hand-authored manifest carries it. `study_ref` is a string that ties the variants to a trade study. `parameters_varied` lists the parameters being varied. `variant_count_confirmed` is a boolean recording whether the engineer approved the variant count before generation.

These are the required fields as they appear in the contract's worked example:

```yaml
contract_version: 4
site: Fairview
study_ref: TS-2026-014
parameters_varied:
  - { name: wall_thickness, unit: mm, range: [3.0, 5.0], step: 0.5 }
  - { name: rib_count, unit: count, range: [2, 4], step: 1 }
variant_count_confirmed: true
```